**Editing prefilled text doesn't remove the question**

When an app or a web address fills the message box for you, changing the words before sending doesn't stop Claude from asking about links in that message. The same goes for a link found only in a message that failed to send and went out again with Retry. Both cases bring up the web fetch prompt in Cowork tasks on your computer, outside Skip all approvals mode. Some accounts have no such prompt, older Claude Desktop versions and cloud tasks may differ, and deployments with an organization's own model provider are excluded.